A nurse educator at a training company on Claude's Enterprise plan gets a message from an admin: the new course-catalog tool is ready in Claude. He opens a chat and isn't sure what to do next.

The admin added it as a custom connector, a remote Model Context Protocol (MCP) server added by URL, in organization settings. On Team and Enterprise plans, that makes it appear in each member's list of connectors, labeled as custom. Members still connect with their own account. He goes to his connectors at claude.ai/customize/connectors/yours, finds the entry labeled as custom, and clicks **Connect** if the connector shows that button. If the server asks him to sign in, he does so at that point.